**Narrow searching, broader fetching in one agent**

Tight limits on what an agent searches do not force the same limits on what it fetches. In Claude Managed Agents (beta header `managed-agents-2026-04-01`), an agent might see search results from `docs.example.com` and `arxiv.org` alone, while its own list for fetching shuts out nothing except `ads.example.com`. This works because domain restrictions are per tool. The first rule is an `allowed_domains` list on the toolset's `web_search` entry, and the second is a `blocked_domains` list on its `web_fetch` entry.